Anyone debugging a browser chat bridged to Claude Managed Agents meets several traps. Proxies can reap the held HTTP response, streaming is gated per organization, and token previews need reconciliation. On the web adapter the handler has to be awaited, since fire-and-forget breaks there. Browser-supplied conversation IDs go through an `ownedSession` check, all four API routes share `getUser` as their one auth boundary, and the card is never stored and is strictly validated on the client. Each of these is documented in `skill.md` of the Chat SDK × Claude Managed Agents quickstart.